A `match block.type` statement inside a loop over `response.content` lets Python print a Claude API response that mixes thinking, tool calls and text:

```python
for block in response.content:
    match block.type:
        case "thinking" if block.thinking:
            print(f"[thinking] {block.thinking}")
        case "tool_use":
            print(f"[tool_use] {block.input['id']}")
        case "text":
            print(f"[text] {block.text}")
```

The guard `if block.thinking` prints a thinking block only when it has text. For a `"tool_use"` block the arguments are in `block.input`; the key `id` belongs to a `get_record` tool that takes an ID. A `"text"` block holds its content in `block.text`.